**Anatomy of a `key` call**

`key`, the member of Claude's `computer_toolset_20260801` toolset that presses keys, shows the full shape of a computer action in a response. This block presses Tab four times:

```json
{
  "type": "tool_use",
  "id": "toolu_01Sb4g7TkY9wLu3pX6zM8eQc",
  "name": "key",
  "toolset_name": "computer",
  "input": { "text": "Tab", "repeat": 4 }
}
```

A `scroll` call keeps the same five fields. Its `name` is `scroll`, and an input of `{"coordinate": [500, 400], "scroll_direction": "down", "scroll_amount": 3}` turns the wheel three clicks downward.